**`claude-vscode.toggleDictation` (Claude Code VS Code extension)**

`claude-vscode.toggleDictation` is the command that starts or stops voice dictation in the Claude Code VS Code extension. Its shortcut is `Cmd+D` on Mac and `Ctrl+D` on Windows and Linux, and the shortcut requires Claude to be focused. Unlike most of the extension's commands, this one isn't in the Command Palette. If you are in the editor, run **Focus Input** first to move focus to the prompt box.